Priya, a data scientist at a software company, has built a bot that looks up passages in a help center and hands them to Claude. She wants a published starting point for comparison before she begins tuning.

The Claude Cookbook guide on retrieval augmented generation (RAG), published July 2, 2024, offers one. Its Level 1 Basic RAG pipeline uses an in-memory vector database with Voyage AI embeddings over the Claude Documentation. On 100 questions it scored:

- Average precision: 0.4283
- Average recall: 0.6592
- Average mean reciprocal rank (MRR): 0.7367
- Average F1: 0.5193
- End-to-end accuracy: 0.71

Those figures come from a recorded run in which Claude 3 Haiku generated the answers and Claude 3.5 Sonnet judged them. If Priya re-runs the evaluation on current models, she should expect different absolute values.